Austin Lau's ad process before Claude Code was manual. For Google Ads copy, the Anthropic growth marketer opened Google Sheets, brainstormed headlines and descriptions, checked character counts by hand, pasted the text into Google Ads, and repeated. Visual ads took even more steps: he copied an existing Figma frame several times, switched to a Google Doc to grab headline copy, switched back to Figma to paste it, and did this across ten or more variations and multiple aspect ratios.